**First run: trying the thinking binding beta in Python**

This short tutorial sends one request to Claude Opus 5.6 with Anthropic's Python SDK. That model has preserved thinking, so thinking blocks you return must pass a prefix check, which confirms that `system`, `tools`, and earlier messages haven't changed since each block was produced.

```python
import anthropic

client = anthropic.Anthropic()

response = client.beta.messages.create(
    model="claude-opus-5-6",
    max_tokens=16000,
    thinking={
        "type": "adaptive",
        "block_binding": {"prefix_mismatch_behavior": "drop_block"},
    },
    messages=[{"role": "user", "content": "Is 2027 a prime number?"}],
    betas=["thinking-binding-controls-2026-08-01"],
)

print(len(response.input_transformations or []))
```

Expect `0`. This is an opening turn, so the request contains no earlier thinking.

The `betas` entry does two jobs. It adds the setting, whose full path is `thinking.block_binding.prefix_mismatch_behavior`, and it adds `input_transformations` to the response.

With `"drop_block"`, a request whose blocks fail the check goes through after the Claude API removes them. The removed blocks aren't billed, although dropping thinking can cost more. The value applies to this call alone, so repeat it on each later call that needs it.

Two variations are worth knowing before you edit the code:

- **Turning thinking off.** Remove `block_binding` too. Combined with `"disabled"` or `"between_tools"`, the setting gets a 400 error on every model.
- **Keeping only the header.** Without the setting, the header leaves the model's input untouched and still reports the array. On models that may return no error for a failed check, such as Claude Haiku 5.5, logging it per response reveals failing blocks that reached the model in production.